Receiving `does not support async tools` from the Claude Messages API leaves a developer with a choice between the model and the feature. This 400 error means that the request uses async tools (it has the wait tool, a running result, or a late result) and that its model doesn't support them. Option one is to move the request to a model that supports async tools. Option two keeps the model: convert the async calls into ordinary calls and delete the wait tool from `tools`.